How many tokens will a Claude Code plugin add to your session? For plugins in Anthropic's official marketplace, you can check by running `/plugin`, going to the **Marketplaces** tab, and opening the plugin. The per-message overhead is estimated as **Every turn**, while the extra tokens from skills and agents after Claude loads them appear as **When invoked**. Both figures sit under **Context cost**. Official plugins can also display a **Last updated** field in that pane.